**Q: We're moving our OTel collector to a new host. If I just point the Claude telemetry destination at the new URL, our auth headers carry over, right?**

They don't. In the Claude API's beta Update a Telemetry Destination endpoint (`POST /v1/organizations/telemetry_destinations/{destination_id}`), `endpoint_url` is the new base URL of the destination's OTLP/HTTP endpoint. It allows at most 2048 characters and follows the same rules as on create. A change of hostname or port first removes every registered header, so send the new endpoint's headers in the same request:

```json
{
  "endpoint_url": "https://otel-new.example.com",
  "headers": {"x-collector-token": "new-token"}
}
```

Changing only the path keeps the headers. If the destination has a `traces.endpoint_url`, a hostname or port change must also set it to a URL with the new hostname and port, or to `null`.